**`environment_token_minted` (Claude Compliance API)**

`environment_token_minted` is an activity type returned by `GET /v1/compliance/activities` in the Claude Compliance API. It records that an environment access token was generated; the Claude Console calls such a token an environment key. `environment_id` is the tagged ID of the environment the token grants access to, and `token_id` is the tagged ID of the generated token. The optional `token_name` holds the name given to the token at generation, if any.